`cache_control` markers are how prompt caching is placed in a Claude API request. When a call reads the cache, the cached prefix (the opening part of the prompt that was stored) is not reprocessed, and time to first token, or TTFT, goes down. The benefit applies to each call that reads the cache. How much time it saves depends on how much of the prompt is cached: the larger the cached part, the larger the saving. Marker placement should follow Anthropic's prompt caching guidance and should not be improvised.